**Honest question from someone fifteen years into this job: does Anthropic think we'll eventually stop reading code altogether?**

Not altogether, but for part of it, likely yes. The authors of Anthropic's December 2026 article "The path to an AI-native SDLC" (software development lifecycle) answer this with "For some code, probably." Their comparison is assembly language: few engineers read it today, and some source code can end up in the same position. They do not set a rule for which code that will be. In their view no single answer fits everyone, and the decision belongs to each organization and team, based on what it needs.